**On-call runbook: a Managed Agents session seems to be doing the wrong thing**

Use this runbook when you have the ID of a Claude Managed Agents session and an interactive terminal with Anthropic's `ant` CLI installed. The command is under the CLI's `beta:` prefix.

1. **Attach.** Run the command below. It loads the existing transcript and then follows new activity live.

   ```sh
   ant beta:sessions connect sesn_011CZkZAtmR3yMPDzynEDxu7
   ```

2. **Check whether you can act.** A session that is `terminated` or archived opens read-only, so you can study it but not steer it. Otherwise you can send messages, interrupt, and allow or deny a tool call that is waiting for approval.

3. **Open the detail.** Ctrl+O toggles tool inputs and results, token usage and status events. Adding `--verbose` or `-v` to the command starts with that detail already expanded.

4. **Find where it went wrong.** PgUp and PgDn scroll the transcript. Once you scroll up, the view stops following new events. Press End to resume following before you judge what the agent is doing now.

5. **Stop the agent if needed.** Esc sends a `user.interrupt` event, which interrupts the running agent.

6. **Give a correction.** Type it and press Enter, which submits the input as a `user.message` event. For a correction that spans several lines, insert newlines with Alt+Enter or Ctrl+J, because a plain Enter sends.

7. **Leave.** Ctrl+C detaches, and so does Ctrl+D when the input line is empty. Neither key ends the session, which carries on running. Whoever connects next gets the full history reloaded.

If the goal was to halt the agent's current work, do step 5 before step 7, since detaching alone does not interrupt anything.